Models that would store requests or responses have no place in an AWS account dedicated to zero data retention (ZDR) for your customers, and Amazon Bedrock can enforce that by blocking them. Since a block can hit a model you depend on, check your models beforehand. Where the account or a project serves Claude Fable, make no change and speak to the Anthropic account team, as Claude Fable can be blocked too. The setting that produces this behavior is the account's retention mode, with the value `none`.